Sanjay is a platform engineer who generates device profiles from scripts and rarely clicks through settings windows. He needs the minimum set of settings to make the Claude app use his company's Google Cloud project, and he is tempted to include both a key file and an OAuth client as a fallback.

Claude Desktop on 3P can be pointed at Google Cloud's Agent Platform (formerly Vertex AI) through configuration keys. He needs to:

- Set `inferenceProvider` to `vertex`.
- Supply a project in `inferenceVertexProjectId`.
- Supply a region in `inferenceVertexRegion`, such as `us-east5`.
- Provide exactly one credential source.

The last rule excludes his fallback idea. Sanjay picks one source, for example a service-account key (`inferenceVertexCredentialsFile`), in-app Google sign-in (`inferenceVertexOAuth*`), Workforce Identity sign-in (`inferenceVertexWorkforce*`) or a credential helper (`inferenceCredentialHelper`).